**Picking up a returning user's session in a fresh container**

When a user comes back after a hybrid-pattern container has spun down, the new container must continue the earlier Claude Agent SDK session. Your application finds the user's session ID in its own database, then passes that ID together with a shared `SessionStore`, which may be a database, key-value store, object store, or an adapter you wrote. In TypeScript the call is `query({ prompt: userInput, options: { resume: sessionId, sessionStore } })`. In Python the two values go into the `resume` and `session_store` fields of `ClaudeAgentOptions`:

```python
from claude_agent_sdk import query, ClaudeAgentOptions, SessionStore
import asyncio

user_input: str = ...
session_id: str = ...
session_store: SessionStore = ...


async def main():
    async for message in query(
        prompt=user_input,
        options=ClaudeAgentOptions(
            resume=session_id,
            session_store=session_store,
        ),
    ):
        ...


asyncio.run(main())
```